A conclusion on messages that Anthropic flagged in a compliance review case can be authorized with an access token printed by `gcloud`. The usual path `/v1/compliance/review/cases/$CASE_ID/respond` follows a prefix that names the project and ends in `/locations/global/claudeOrganization/invoke`.

```bash
curl https://claude.googleapis.com/v1/projects/$ANTHROPIC_GOOGLE_CLOUD_PROJECT/locations/global/claudeOrganization/invoke/v1/compliance/review/cases/$CASE_ID/respond \
    -H 'Content-Type: application/json' \
    -H 'anthropic-version: 2026-10-21' \
    -H "Authorization: Bearer $(gcloud auth application-default print-access-token)" \
    -d '{"determination": "no_violation"}'
```

The command permanently closes the case with no violation. It is how curl calls the Claude API's beta Respond to Review Case endpoint on Google Cloud (Anthropic managed).